**Expiring an instruction without editing the history**

An agent loop may need an instruction to stop applying later while the conversation history stays untouched, so that the prompt cache still matches and subsequent thinking blocks remain valid. On the Claude API, a turn-scoped system message (beta `mid-conversation-system-clear-at-2026-08-21`) does this. Its instruction holds until the next user message, and the application never deletes it from `messages`. The entry looks like `{"role": "system", "content": ..., "clear_at": "next_user_message"}`, where the `clear_at` field is what makes it turn-scoped.